A health journalist has been using Claude with a connector that reaches two research paper servers. Before citing a paper he found this way, he wants to know what kind of papers those servers hold and whether they had been reviewed by other researchers when they went up.

The connector in question is the bioRxiv Connector from the Claude marketplace, and the two servers it accesses are bioRxiv and medRxiv. Both are preprint servers. They host research papers in the biological and medical sciences, and those papers are posted before peer review.

That answers both parts of his question. The subject matter is biology and medicine, and a paper's presence on bioRxiv or medRxiv does not mean that it passed peer review, because posting comes before that step. He can accurately describe such a paper as a preprint.